**How do I change settings when deploying the CDK stack in the re:Invent long-horizon coding agent demo?**

In anthropics/riv2025-long-horizon-coding-agent-demo, the archived repository built for the AWS re:Invent 2025 demo, the AWS CDK stack is configured through context variables. You override them at deploy time on the command line:

```bash
cdk deploy -c key=value
```

There are six: `projectName`, `environment`, `vpcId`, `agentCoreRoleName`, `agentRuntimeId` and `logRetentionDays`. The repository's onboarding guide still says to always use `make deploy-infra`, because a bare `cdk deploy` without context variables creates a new VPC and attaches policies to the wrong role.